"Build me the page" can be the entire request for a post-earnings slide, with no recap of the reported results or the investment thesis. It works because of the Excel-to-PowerPoint handoff: the conversation held in Claude for Excel carries into Claude for PowerPoint. Once the user has signed off on the cells and opened the deck, the slide build starts with knowledge of what changed in the workbook.